`displayMode`, the host context field that holds an MCP App view's current mode, becomes `inline` when the view is replaced. A view is one rendered instance of the app's UI. A new tool call's view can replace one that is open in Claude's side panel or full screen, and a replaced view that supports `inline` returns to the conversation. This TypeScript notices the change with the MCP Apps SDK (`@modelcontextprotocol/ext-apps` 1.4.0 or later), where `app` is the view's `App` instance:

```ts
app.addEventListener("hostcontextchanged", () => {
  if (app.getHostContext()?.displayMode === "inline") {
    console.log("The view is in the conversation");
  }
});
```